**Do I need a cursor loop to list all Message Batches in Python?**

No cursor handling is required. Although the Claude API returns list results in pages, the Anthropic Python SDK requests further pages by itself while a loop consumes the items. With the async client it looks like this:

```python
import asyncio
from anthropic import AsyncAnthropic

client = AsyncAnthropic()


async def main() -> None:
    all_batches = []
    async for batch in client.messages.batches.list(limit=20):
        all_batches.append(batch)
    print(all_batches)


asyncio.run(main())
```

Synchronous code uses a plain `for` over the same call. The feature is called auto-pagination.